Taking a saved tester off a Linked billing app on Claude Platform (beta) ends all connections to the app that they approved, and it needs no final save. The Claude Console does require a **Settings** tab with no pending edits, so settle any with **Discard** or **Save changes** first. Then remove the person's address from the **Test users** list. The Console asks for confirmation, and the button that completes the action is **Remove**.